**Q: To see the latest Zoom endpoints, the spec file on GitHub is the place to check, isn't it?**

It isn't. Zoom's official OpenAPI specs are deprecated, and the v2 file was last updated in November 2018. For the most up-to-date Zoom API documentation, the OpenAPI reference in the partner-built Zoom plugin (anthropics/knowledge-work-plugins) sends readers to Zoom's official reference instead. It names two pages. The REST API Reference is at https://developers.zoom.us/docs/api/rest/reference/zoom-api/methods/, and the API Changelog is at https://developers.zoom.us/changelog/. Both are on developers.zoom.us, and they are the places the Zoom plugin points to when current documentation matters.